**My MCP server misbehaves when connected to Claude.ai. Am I correct that the Issues tab of anthropics/claude-ai-mcp is where I report that?**

That's correct. The anthropics/claude-ai-mcp repository on GitHub, which acts as the communication hub for MCP (Model Context Protocol) integration in Claude.ai, directs people to its Issues for reporting bugs with MCP servers or integrations. Issues has a second use as well: requests for new features or improvements go there too. A fault in how your server works with Claude.ai and an idea for making the integration better therefore both belong in the same place, while announcements are followed separately through the repository's Discussions.